**First time giving Claude a tool. Where does `betaZodTool` come from, what fields does it take, and where's the answer afterwards?**

In the Anthropic TypeScript SDK, `betaZodTool` is a beta helper imported from `@anthropic-ai/sdk/helpers/beta/zod`. Give it a `name`, an `inputSchema` built with Zod's `z.object()`, a `description`, and a `run` function:

```typescript
import { betaZodTool } from "@anthropic-ai/sdk/helpers/beta/zod";
import { z } from "zod";

const anthropic = new Anthropic();

const stockTool = betaZodTool({
  name: "check_stock",
  inputSchema: z.object({ item: z.string() }),
  description: "Check how many units of an item are in stock",
  run: (input) => `There are 12 units of ${input.item} in stock`
});

const finalMessage = await anthropic.beta.messages.toolRunner({
  model: "claude-opus-5-6",
  max_tokens: 1000,
  messages: [{ role: "user", content: "Do we have any staplers?" }],
  tools: [stockTool]
});

console.log(finalMessage.content);
```

List the tool in `tools` and await `anthropic.beta.messages.toolRunner()`, which routes the model's inputs to `run` and sends the result back. The answer is in `finalMessage.content`.